`.max_tokens(64_000)` is an example of a large limit that calls for streaming in the Anthropic Rust SDK (beta). The SDK returns an error when a Claude API request with a large `max_tokens` value isn't streamed. A caller that only wants the finished message streams anyway and leaves out the event loop.

```rust
let params = MessageCreateParams::builder()
    .model(Model::ClaudeOpus5_6)
    .max_tokens(64_000)
    .messages([question])
    .build();
let stream = client.messages().create_stream(params).accumulate().await?;
let message = stream.final_message().await?;
```